**Changing network, script, or variable settings for a cloud environment**

To adjust what a Claude Code cloud session can reach, what runs before Claude starts, or which variables are set, open the environment's dialog from the environment selector at claude.ai/code. For one of your own environments, hovering over its row reveals a settings icon on the right. For a fresh one, choose **New environment**. Inside, pick the **Network access**, **Setup script**, or **Environment variables** row. Existing environments are saved with **Save changes**; new ones with **Add environment**, after which the new session runs in what you added.